**Four misconceptions about Claude admin keys that span organizations**

A parent organization can have several Claude organizations beneath it. These beliefs about Admin API keys in that arrangement are mistaken.

**"A new key from claude.ai covers all of our organizations."** It covers the organization in which it was created. Creating a key that spans every organization under the parent takes two things: the parent's enrollment in Centralized Management, and a Claude Enterprise organization among those it includes. Without both, create one key in each organization.

**"Our older cross-organization key has lost its reach."** It hasn't. A key from claude.ai or the Claude Console that already works across all organizations continues to have that access.

**"Any parent organization admin can create any spanning key."** The role follows the scopes. A key limited to group scopes can come from a parent organization owner or admin, whereas Compliance API scopes call for a parent organization owner. Both creation and deletion happen at https://admin.claude.com/api-keys, under **Identity and access**.

**"A `read:org_audit` key is replaced by one new key with the same scope."** Under Centralized Management, the replacement is built from four other scopes:

* `read:compliance_activities`
* `read:compliance_user_data`
* `read:compliance_org_data`
* `read:rbac_groups`

Those four may not be the whole answer. A program that reads members, invites, or custom roles needs a `read:members` key as well, created separately in each organization.